**Has this connector been closed to member requests?**

Before suggesting that colleagues ask for a connector in claude.ai, a tool can check whether their Claude Enterprise organization has blocked it from requests. The Admin API's Connectors API holds that information. It's in beta, requires the header `anthropic-beta: ce-connectors-2026-09-16`, and is unavailable to organizations with HIPAA readiness enabled. The blocked set comes from `GET /v1/organizations/connector_request_blocks`, and a lookup by directory connector uses `GET /v1/organizations/connector_request_blocks/{directory_connector_id}`.